Tuning a payroll-software help agent has dragged on for a month because nobody on the team can say when to quit. Someone always has one more idea.

The `hillclimb` command in the Claude API skill comes with a fixed procedure and a fixed ending. Each round, it proposes exactly one change and runs the full task set. A change survives on two conditions: the measured number moved, and the mechanism that the search predicted is visible in the usage data, for example fewer output tokens after lowering effort. Once three consecutive rounds bring nothing, the search stops. Its last act is to confirm the winning configuration on fresh runs. For the payroll team, that replaces an open-ended debate with a rule known before the first run.